At the end of each month, a senior accountant at a software startup stays late matching bank statements to the books, booking expenses that have not yet been billed and working out why account balances moved. She wants help with these tasks but does not want entries going through unseen. Rillet, an agentic ERP (enterprise resource planning system) listed on Claude Marketplace, lets her put AI agents to work on the close, the process of finalizing a period's books. The agents execute multi-step accounting workflows that range from bank reconciliations and accruals to flux analysis, which examines changes in balances. Her three late-night chores correspond to those three named workflows. Rillet's listing pairs this capability with human review and approval, so she would check and approve what the agents produce.